The step from `high` to `medium` effort on Claude Sonnet 5.5 is a real tradeoff for long-horizon coding. Effort governs thinking, tool calling, and self-verification, and `high` is this model's default. On Anthropic's SWE-bench Pro subset (2 runs each), `medium` scored about 7 points lower for about 59% of the cost per task. On Anthropic's internal agentic-coding benchmark (1 attempt per task), it scored 62.7% compared with 77.8%. Re-running only the failed tasks at higher effort turns the tradeoff back into a saving, provided the outcome can be checked.